A veterinary reference chatbot still shows some users a declined answer, with no error in the logs, even though every request carries `"fallbacks": "default"`.

This is expected with default routing in server-side fallback, the beta Claude API feature (header `server-side-fallback-2026-07-01`) in which a safety-classifier refusal's category picks a backup model. The original refusal is returned in three cases:

- The category has no recommended model.
- The category is excluded from server-side fallback.
- The account can't access the models for that category. Inaccessible models are dropped silently, and if none remains, nothing else runs.

There is one more quiet case: when the requested model has no fallback models at all, the request simply runs on that model alone. The chatbot therefore still needs a screen for refusals.